**Go tooling without an install step**

Wei, an infrastructure engineer, keeps a note telling new hires how to fetch an import-sorting tool and a linter for the team's Go services. She wants an agent to run those tools without that setup note.

In an Agent Skill, the `SKILL.md` instructions file can use `go run` as a one-off command. `go run` compiles Go packages and runs them directly, and because it is part of the `go` command, no extra tooling is needed:

```bash
go run golang.org/x/tools/cmd/goimports@v0.28.0 .
go run github.com/golangci/golangci-lint/cmd/golangci-lint@v1.62.0 run
```

The suffix after `@` matters. Either pin a version, as `@v0.28.0` does here, or write `@latest`, so the command is explicit about what it runs. Wei pins, which keeps the behavior of the command the same over time.